**Hash mismatch on a skill file: can I use it anyway?**

*My MCP host fetched a skill file whose hash differs from the listing. The author probably just pushed an update, so surely it's fine to load?*

No. Under SEP-2640, the MCP Skills Extension proposal (created 2026-04-23, status Final), a host that retrieves a file listed in a skill's `resources` array MUST verify the content against the SHA-256 digest in that file's entry. A mismatch means the bytes are not what the listing promised. The file might be corrupted, someone might have tampered with it, or the listing might be stale because the skill was updated after you fetched it. The cause makes no difference to the rule: the host MUST NOT use the unverified content, even when an innocent update is the real explanation.